**Token scopes in MCP Enterprise-Managed Authorization**

Respecting token scopes is a client requirement of the Enterprise-Managed Authorization extension for the Model Context Protocol (MCP), which lets an organization's identity provider (IdP) control access to MCP servers. Tokens issued by enterprise IdPs may carry scope restrictions that differ from those of standard MCP authorization, where each user authorizes a client independently. The MCP client must honor those scopes, and it must handle scope errors gracefully when they occur.